**Questions and answers on Kane CLI Agent Tests**

*What does the plugin contain?*
Kane CLI Agent Tests, listed among the plugins in the Claude marketplace, contains five testing skills for a coding agent: `scaffold-agent-tests`, `kane-write-e2e`, `run-kane-tests`, `kane-failure-triage` and `kane-pr-evidence`.

*Does a user have to sign up for an account?*
No account is needed, according to the plugin's listing, which also says that the plugin is local by default.

*Are real-browser runs with Kane CLI switched on from the start?*
They are not. The listing calls these runs optional, and they remain off until the user allows them.

*Which skill handles a broken test, and what does it do first?*
The skill is `kane-failure-triage`, and its first step is to classify the failure. It is to be used only when the user asks to fix, debug or triage a test that is failing or flaky, meaning one that passes on some runs and fails on others. The kinds of test it covers are end-to-end, UI, browser, Playwright, Cypress and Kane CLI tests. It also covers a red build when one of those tests caused it.

*Can `kane-pr-evidence` be used in a session where no tests ran?*
Its description rules that out, because it requires that tests were run in the session. It also requires that the user ask either what was tested or for the testing section of a pull request description. With both conditions met, the skill's output is a short "Tested" section, and the acceptance criteria are part of it.